The Python function `verify_changes` checks a file after an edit made with the Claude API's text editor tool (`str_replace_based_edit_tool`). Files ending in `.py` are opened in binary mode and parsed with the `ast` module; other file types get "No checks defined for this file type". `OSError`, `SyntaxError` and `ValueError` are caught and reported as a failure string.

```python
def verify_changes(file_path):
    """Run tests or checks after making changes."""
    try:
        # For Python files, check for syntax errors
        if file_path.endswith(".py"):
            with open(file_path, "rb") as f:
                ast.parse(f.read(), file_path)
            return "Syntax check passed"
        return "No checks defined for this file type"
    except (OSError, SyntaxError, ValueError) as e:
        return f"Verification failed: {e}"
```